**The config-guide skill and the @Claude configuration model**

@Claude is the agent that responds when someone tags `@Claude` in a connected chat surface, and remote Claude Code sessions back it. The Claude Code plugin claude-tag-troubleshoot, kept in the GitHub repository anthropics/claude-tag-plugins, helps people set it up and debug it. One of the plugin's skills, `config-guide`, serves as the reference for configuring @Claude agents. Its subject matter spans agents, agent scopes, identity profiles, presets, connections, rules, GitHub repositories and custom instructions, and it also explains the inheritance model and best practices for configuration.

The guide's starting point is that configuration lives in the claude.ai admin settings as a small set of layered objects. These are agents, agent scopes and identity profiles, together with the presets, connections, repos and instructions attached to them. In the guide's words, "The layering decides what any given session can see and do."

Slack is the surface the guide is currently written for. The frontmatter of the skill, the metadata block at the top of its `SKILL.md`, names it and lists its allowed tools, as this excerpt shows:

```yaml
name: config-guide
allowed-tools: Read
```

`SKILL.md` describes itself as an index. It directs Claude to read whichever reference file matches the topic the user raised, and it characterizes each of those files as short and self-contained. There are five of them, and all five live in the same directory as `SKILL.md`.